Creating a workspace, service account, federation issuer or federation rule with the Anthropic Terraform provider from a terminal requires an organization-level credential for the Claude API. An organization admin gets one by logging in under a separate profile with the `org:admin` scope, which also activates that profile. The first command below does so, and the second returns to the `default` profile when the work is done:

```bash
ant auth login --profile admin --scope org:admin
ant profile activate default
```